On a translation agency's platform, the sign-in service holds any token containing an unfamiliar field until someone on call looks at it. A developer extending the service to AI agents asks whether that rule should carry over.

It shouldn't. The agents sign in with workload authorization grants, short-lived JWTs that Claude Managed Agents sends to an OAuth token endpoint (beta, available by request). An authorization server ignores any claims in a grant that it doesn't recognize. An unknown claim is no reason to hold or refuse the request, and a grant expires at most 45 seconds after issue anyway.

The developer reads the documented claims, such as `iss`, `sub`, `aud`, `nbf`, `exp` and `jti`, and skips the rest. All required checks still run on every grant, and a failed check returns a standard OAuth error such as `invalid_grant`.